**Comparing the item attributes of `anthropic_beta_organization_webhooks`**

The Anthropic Terraform provider (public beta) describes webhook endpoints through the `anthropic_beta_organization_webhooks` data source. Each entry in its `items` list has nine attributes, all read-only: `id`, `name`, `description`, `url`, `enabled_events`, `state`, `disabled_reason`, `created_at` and `updated_at`. Several of them look alike and differ in meaning.

**`name` and `description`.** Both are Strings that describe the endpoint in words. The `name` is a short label, while the `description` contains notes about the endpoint. When none was given, each comes back as an empty string.

**`created_at` and `updated_at`.** These two Strings share the RFC 3339 format. The first marks when the endpoint was created, and the second marks when the endpoint was last changed.

**Three kinds of empty string.** An empty value has a different meaning depending on the attribute:

| Attribute | An empty string means |
|---|---|
| `name` | No label was given |
| `description` | No notes were given |
| `disabled_reason` | The endpoint is enabled, or you disabled it yourself |

The last row covers two situations because `disabled_reason` records only why Anthropic disabled an endpoint automatically. An empty `disabled_reason` therefore does not show that an endpoint is receiving deliveries. The `state` attribute, which is "disabled" or "enabled", is the one that says whether deliveries are sent.